`ant messages count-tokens` is the `ant` CLI command for counting tokens against a Claude model. `--model` names the model, `--message` supplies the message, and a file is referenced in the message content with an `@` path such as `@./CLAUDE.md`. The option `--transform input_tokens` selects the count from the response. This invocation counts `CLAUDE.md` for `claude-opus-5-6`:

```sh
ant messages count-tokens --model claude-opus-5-6 \
  --message '{role: user, content: "@./CLAUDE.md"}' \
  --transform input_tokens -r
```